`/resume` and similar session-switching commands in Claude Code treat browser tabs cautiously, and exiting Claude Code follows the same rule. The tabs concerned are the ones tied to the session through the Claude in Chrome integration. Claude Code closes them only if every one of them is an empty new tab. When any of them has a page loaded, that condition is not met and Claude Code does not close them.